**Q: We run on Claude Platform on AWS. Do I fetch a memory version with the same api.anthropic.com request and bearer key?**

The path stays the same, but the host and authentication change. On Claude Platform on AWS, the beta Retrieve a Memory Version call goes to a regional `aws-external-anthropic` host and is signed with AWS SigV4:

```bash
curl https://aws-external-anthropic.$AWS_REGION.api.aws/v1/memory_stores/$MEMORY_STORE_ID/memory_versions/$MEMORY_VERSION_ID \
    -H 'anthropic-version: 2026-10-21' \
    -H 'anthropic-beta: agent-memory-2026-07-22' \
    --aws-sigv4 "aws:amz:$AWS_REGION:aws-external-anthropic" \
    --user "$AWS_ACCESS_KEY_ID:$AWS_SECRET_ACCESS_KEY" \
    -H "x-amz-security-token: $AWS_SESSION_TOKEN" \
    -H "anthropic-workspace-id: $ANTHROPIC_AWS_WORKSPACE_ID"
```

Your AWS access key and secret go in `--user`, the session token in `x-amz-security-token`, and the workspace ID in `anthropic-workspace-id`. The region appears twice, in the hostname and in the signing string. The result is one memory version, a single recorded change to a memory.